The tool runner in the Claude API's Go SDK (`BetaToolRunner`, beta) automates the tool use loop: it always runs the tools that Claude calls, then appends the assistant message and the tool results to the conversation. A loop that a developer writes around the runner therefore cannot deny a call. Changing `runner.Params`, the runner's request parameters, is no workaround, since such edits affect only later requests.